**Q: Got the ARN of my AWS KMS key. What do I click in the Claude Console to register it?**

To register it as a customer-managed encryption key (CMEK) on Claude Platform, go to the **Encryption keys** section of the Data retention page and follow these steps:

1. Click **Add key**.
2. Type a **Display name** for the key.
3. Choose **AWS KMS** and click **Continue**.
4. Confirm that your key policy includes the **Organization ID for the key policy** that the dialog box displays.
5. Paste the ARN into the **KMS key ARN** field and click **Add**.

Adding the key is only the first stage on Claude Platform. After that, you click **Verify** beside the key and then attach it to a workspace.